"Why didn't it ask the harbormaster first?" A marina's agent on the Claude API had reassigned a berth, and house rules say that the harbormaster approves such moves on a tablet screen. The agent made the change through a general shell command.

Claude doesn't know an application's security boundary, approval policy or UX surface. It emits tool calls, and the harness, which is the developer's code around Claude, handles them. Gating, approval and rendering therefore belong in the harness. What the harness can do depends on the shape of the calls that it receives. A bash call arrives as an opaque command string, with nothing reliable to attach the harbormaster's rule to. If berth reassignment becomes a dedicated tool with typed arguments for the boat and the berth, the harness can recognize the call, show it on the tablet and hold it until it is approved.